**Sharing Claude project threads by link (beta)**

Sharing project threads by link is a Claude feature that the Claude changelog announced on November 13, 2026, under the title "Share project threads by link." It lets a user take a thread from a personal project and share it through a link. The announcement marked the feature as beta and listed it as available on Pro and Max plans.